**Design note: administering Claude Code 2.1.113 to 2.1.117 across a team**

This note records five changes from April 2026 that affect a centrally run Claude Code deployment.

**Plugin marketplaces.** Managed settings are settings that an administrator controls. Two of their keys, `blockedMarketplaces` and `strictKnownMarketplaces`, were enforced at four points as of 2.1.117 (April 22, 2026): plugin install, update, refresh, and autoupdate. A marketplace policy that must hold at all four points calls for that version as the minimum.

**Release downloads.** In 2.1.116 (April 20, 2026), Claude Code and its installer moved to `https://downloads.claude.ai/claude-code-releases`, replacing the earlier claude-code-releases URL on `storage.googleapis.com`. Network rules written for the old host deserve a check.

**Sandbox network.** Version 2.1.113 (April 17, 2026) introduced `sandbox.network.deniedDomains`. A domain listed there was blocked even if an `allowedDomains` wildcard covered it, which suits a broad allowance with a few exceptions.

**Local retention.** The retention sweep governed by `cleanupPeriodDays` grew in 2.1.117 to include `~/.claude/tasks/`, `~/.claude/shell-snapshots/`, and `~/.claude/backups/`.

**Telemetry.** OpenTelemetry output gained fields in 2.1.117. For slash commands, `user_prompt` events began carrying `command_name` and `command_source`. The names of custom and MCP commands were redacted unless `OTEL_LOG_TOOL_DETAILS=1` was set, so a dashboard that counts custom commands by name needs that variable. An `effort` attribute was added to `cost.usage`, `token.usage`, `api_request`, and `api_error`, but only when the model supported effort levels, so queries should tolerate its absence.